A bookkeeper named Tomasz is tinkering with Anthropic's email-agent demo, a local-only sample app in the claude-agent-sdk-demos repository. He has written a chat button that archives a batch of messages, and he wants to know what his code should hand back once it finishes.

The demo's action-creator skill, which guides the writing of these one-click buttons (called actions), says the action's `handler` function must always return an `ActionResult` object. Two fields are required: `success`, a boolean, and `message`, a human-readable string. The chat shows that success or failure message after the click. Three fields are optional: `data` for structured data, `suggestedActions` for follow-up actions, and `refreshInbox` to refresh the inbox.

```typescript
return {
  success: true,
  message: "Human-readable result",
  data: { key: "value" },
  suggestedActions: [],
  refreshInbox: true
};
```

Since Tomasz's button removes mail from the inbox, `refreshInbox: true` suits his case.